**Handling lab notebooks and papers in a research helper**

Rafael, a graduate student, points a Python agent at a folder that mixes analysis notebooks with PDF papers. His activity log expects plain text from every file and prints nothing useful for either kind.

The `Read` tool in the Claude Agent SDK for Python gives each kind its own output shape, marked by the `type` key. For `"notebook"`, the `file` object has `filePath` and `cells`, a list of the notebook's cells. For `"pdf"`, `file` has `filePath`, `base64` (the PDF data, Base64-encoded) and `originalSize`, the file size in bytes.

```python
def log_read(output: dict) -> None:
    f = output["file"]
    if output["type"] == "notebook":
        print(f["filePath"], len(f["cells"]), "cells")
    elif output["type"] == "pdf":
        print(f["filePath"], f["originalSize"], "bytes")
```

A PDF can also arrive as type `"parts"`, with pages extracted as images, so Rafael's `"pdf"` branch does not catch every paper.